An internal prototyping tool at a furniture maker has a dropdown for choosing which model powers each assembly-instructions agent, and a developer needs valid IDs to fill it. Claude Managed Agents (beta, header `managed-agents-2026-04-01`, on the Claude API and Claude Platform on AWS) supports these models:

- Fable: `claude-fable-5-2`, `claude-fable-5-1`, `claude-fable-5`
- Mythos: `claude-mythos-5-2`, `claude-mythos-5-1`, `claude-mythos-5`, `claude-mythos-preview`
- Opus: `claude-opus-5-6`, `claude-opus-5-5`, `claude-opus-5`, `claude-opus-4-8`, `claude-opus-4-7`, `claude-opus-4-6`, `claude-opus-4-5-20251101`
- Sonnet: `claude-sonnet-5-6`, `claude-sonnet-5-5`, `claude-sonnet-5`, `claude-sonnet-4-6`
- Haiku: `claude-haiku-5-5`, `claude-haiku-4-5-20251001`

That makes twenty entries. Two of them carry a date suffix, `claude-opus-4-5-20251101` and `claude-haiku-4-5-20251001`, and the dropdown should store those in full. Building the menu from this fixed list, instead of offering a free-text box, keeps colleagues from entering a model that isn't on it.